**Q: Is the Linear connector all I need for Claude Tag, or is there something else to install?**

Add the Linear plugin as well. The Claude Tag Linear connector gives Claude a credential for Linear's HTTP API, and the Linear plugin from Anthropic's plugin marketplace is what tells Claude how to call that API. The two are meant to be used as a pair. You can often handle both at once: if the connect form offers to include the Linear plugin, keep that box selected. When the form doesn't offer it, add the plugin on Claude Tag's Skills and plugins tab.